A user who connects Claude to Salesforce event data may ask what happens to their login details. Blackthorn's answer, in its Claude marketplace listing, is: "Claude never sees your Salesforce password; refresh tokens are encrypted at rest." The statement is Blackthorn's own and applies to Blackthorn Forge MCP, its MCP server for native Salesforce event management.